A consent screen has to tell the user which app wants access to their account. When the authorization server for an MCP connector identifies Claude through a Client ID Metadata Document, whose address is the HTTPS URL Claude sends as `client_id`, the name to show is that URL's host. The contents of the document are self-asserted, and for that reason the server should leave aside the name that the document declares in its `client_name` field.